A biotech startup's developer is asked whether the new upload filter would stop a researcher determined to get a restricted report into Claude. The honest answer is no, if the filter depends on labels.

The filter is an AI security server connected through Inference hooks on Claude Enterprise, using file checks (beta) to deny files by Microsoft Purview sensitivity label. Such a label is only text inside the file. Anyone able to edit the report can alter the label or strip it out. A label rule therefore catches slips, such as attaching the wrong document, and doesn't stop a member who means to get around it.

Two practices follow for the startup. The server shouldn't allow a file solely because no label was found. Before anyone relies on the rule, the developer should test it with files that the startup itself labeled.